**If an Access Transparency event shows up late on the Activity Feed, after newer ones were already read, does `axt-verify run` miss it?**

It picks the event up, because consecutive runs overlap. `axt-verify run`, which verifies events against the transparency log (beta), does not resume exactly where the last run stopped. It begins 7 days before the newest event that the previous run read, measured by `created_at`. Events that the feed lists late or out of order therefore get read.

The Activity Feed's delivery time is 2 business days, which is shorter than the 7-day overlap, so a late arrival still lands inside a later run's window. If you need a different duration, set it with the `--overlap` flag.